Rosa runs a family bakery with six employees. Her nephew keeps telling her to "just use AI," but she worries that handing work to a chatbot will make the shop feel less like hers. She wants training that respects why she opened the business.

The Claude Academy course "AI Fluency for small businesses" fits this need. It is meant for small business owners and their staff, and it builds practical skills for collaborating with AI through a method called the 4D Framework (Delegation, Description, Discernment, and Diligence). The course applies that framework to everyday business tasks such as research, customer data, and operations, with the stated aim of staying true to the business's mission and values. Rosa can take the course herself, and her staff belong to its intended audience too.